**Do settings-declared marketplaces come back after a registry reset?**

*Q: I had to wipe `~/.claude/plugins/known_marketplaces.json` because it was corrupted. Some of my marketplaces come from `extraKnownMarketplaces` in my settings, though. I assume I have to add those again by hand like the rest?*

Not those. That file is Claude Code's registry of added plugin marketplaces. After you delete it or replace its contents with `{}`, Claude Code re-registers any marketplace that your user settings or managed settings declare in `extraKnownMarketplaces`. This happens the next time you start Claude Code in a folder you've trusted, so launch it in such a folder.

For the other marketplaces you had added, run `claude plugin marketplace add <source>` for each one.